Used to typing a quick role-and-content dictionary in Python, a developer joins the Java team behind a music school's practice app and needs to send a student's question to Claude Opus 5.6. A user message is the turn in a Messages API request that carries the person's text, and the Anthropic Java SDK adds it on the params builder:

```java
var message = client.messages().create(MessageCreateParams.builder()
    .model(Model.CLAUDE_OPUS_5_6)
    .maxTokens(1024)
    .addUserMessage("How do I practice scales?")
    .build());
```

Her old habit works in four SDKs: Python, TypeScript, PHP and Ruby take a plain map with `role` set to `user` and `content` set to the text. C# builds an object, `new UserMessageParam { Content = "Hello, Claude" }`. Go wraps a text block, `anthropic.NewUserMessage(anthropic.NewTextBlock("Hello, Claude"))`. In Java, C# and Go the role is already in the method or type name.